**Code quality review in Phase 3 of mcp-builder**

Phase 3 of Anthropic's mcp-builder skill (anthropics/skills on GitHub) is titled Review and Test, and it opens with a code quality review of the MCP (Model Context Protocol) server. Claude is told to check four things: that no code is duplicated, which the skill calls the DRY principle; that error handling is consistent; that type coverage is full; and that tool descriptions are clear. Building and testing is the step that follows.